**Q: I pasted a plugin's hook into managed settings on our Claude Desktop SSH host and left `CLAUDE_PLUGIN_ROOT` in. Claude Code still fills that in, doesn't it?**

It doesn't. A hook defined in Claude Code settings doesn't get the plugin's variables, so replace them in the scripts and in your copy of the hook:

* `CLAUDE_PLUGIN_ROOT`: use the path of the folder on the remote machine where you copied the scripts.
* `CLAUDE_PLUGIN_OPTION_<KEY>`, or `${user_config.<key>}` in the hook: use that plugin option's value.

Secret options are the exception. Don't write their values in. Take each argument that contains the secret out of the hook, and have the script read it from a file that only the people the hook applies to can read. Claude runs as those people and can read that file too.